An in-process LRU (least recently used) cache is the primary cost control for MCP tools that wrap a third-party API, according to the abuse-protection reference of the `build-mcp-app` skill in Anthropic's `mcp-server-dev` plugin. The cache is keyed on the normalized query, has a TTL (time to live) of hours, and keeps secrets out of the key. Repeat queries become free, and thundering-herd load is absorbed. The reference adds: "Rate limits are the safety net, not the first line."